**Comparison: four ways a financial advisor can work with Claude**

Anthropic presents four ways for advisory teams to bring Claude into the workday.

| Option | Where it works | What an advisor can do |
|---|---|---|
| Claude for Microsoft 365 | Excel, with support in PowerPoint, Word and Outlook | In Excel, pull custodian and portfolio data into a review, update plan assumptions without breaking formulas, and build proposal or cash-flow models from scratch |
| Claude for Google Workspace | A side bar in Google Docs, Sheets and Slides | Bring in account history, live numbers and data directly from the firm's sources |
| Claude Tag (beta) | Any Slack thread | Tag @Claude to pull details before a review, turn a thread into follow-up tasks, or flag what needs an advisor's call in a channel |
| Claude for Financial Advisors plugin | Claude | Run workflows such as client onboarding, meeting preparation and follow-up, portfolio reviews, proposals and compliance reviews |

The options differ in setting. The Microsoft 365 and Google Workspace options place Claude inside spreadsheets, documents and slides. Claude Tag is shared: it picks up the team's context, everyone sees its answer, and admins decide which tools it can reach. The plugin tailors Claude to advisor work and has review steps and audit trails built in.

Anthropic also says Claude Cowork is now just Claude, so users no longer have to choose where to get work done. That update is rolling out to Pro and Max plans, with more plans to follow.